**Using AWS credentials to post events to a Managed Agents session**

Someone holding an AWS access key ID, secret access key and session token can use them, in place of an Anthropic API key, to call the beta Send Events endpoint of Claude Managed Agents on Claude Platform on AWS. The token goes in `x-amz-security-token` and the key pair in `--user`. The method is AWS SigV4 signing, set with curl's `--aws-sigv4` option.

```bash
curl https://aws-external-anthropic.$AWS_REGION.api.aws/v1/sessions/$SESSION_ID/events \
    -H 'Content-Type: application/json' \
    -H 'anthropic-version: 2026-10-21' \
    -H 'anthropic-beta: managed-agents-2026-04-01' \
    --aws-sigv4 "aws:amz:$AWS_REGION:aws-external-anthropic" \
    --user "$AWS_ACCESS_KEY_ID:$AWS_SECRET_ACCESS_KEY" \
    -H "x-amz-security-token: $AWS_SESSION_TOKEN" \
    -H "anthropic-workspace-id: $ANTHROPIC_AWS_WORKSPACE_ID" \
    -d '{"events": [{"content": [{"text": "Where is my order #1234?", "type": "text"}], "type": "user.message"}]}'
```